An all-day planning chat that resends its history on every request accumulates input tokens steadily. On Fable / Mythos 5/5.1/5.2, Opus 4.6+ and Sonnet 4.6+, the Claude API can respond to that growth by summarizing the older context itself, server-side and automatically, once input reaches a trigger whose default value is 150K tokens. Models outside that list are not covered. The feature, still in beta, is called compaction, and it requires the client to pass the returned `compaction` block back in subsequent requests.